**I've written my tutoring instructions for Claude. Am I done, or is there a way to check they work?**

Test them first. Claude Academy's AI Fluency for Students course advises trying your AI learning partner, the study buddy you configured, on a real example from your current coursework. Watch whether it maintains its tutoring role or slips into just giving answers. If you bring it a problem from this week's assignment and receive a full solution instead of hints and questions, adjust the instructions. The course then has you save the configuration instructions as a conversation guide for future use. The same steps apply whether you set up Claude or another AI assistant.